**I remember fast mode being behind a beta header. Do I have to send it with every fast request?**

Only for one combination. The `fast-mode-2026-02-01` beta header is required in Messages API requests to Claude Opus 5, where fast mode is in research preview. Beta headers give access to experimental features before they join the standard API.

Claude Fable 5.2, Claude Mythos 5.2, Claude Opus 5.6, and Claude Opus 5.5 need no header on the platforms that offer fast mode for them. This Python SDK request to Claude Opus 5.5 on the Claude API asks for faster inference with `speed` alone:

```python
client = anthropic.Anthropic()

response = client.messages.create(
    model="claude-opus-5-5",
    max_tokens=1024,
    speed="fast",
    messages=[{"role": "user", "content": "Hello"}],
)
print(response.usage.speed)  # "fast" or "standard"
```